**`evaluated_permission: "ask"` on `agent.custom_tool_use`**

The value `ask` in `evaluated_permission` means that a custom tool call in Claude Managed Agents (beta) waits for a `user.tool_confirmation` naming the id of the `agent.custom_tool_use` event. The confirmation carries that id in `tool_use_id`:

```json
{
  "type": "user.tool_confirmation",
  "tool_use_id": "EVENT_ID",
  "result": "allow"
}
```

If the client allows the call, it then runs the tool and sends `user.custom_tool_result` for the same id. No new `agent.custom_tool_use` event comes for the call.